Claude Sonnet 5.6 hands its thinking and tool choice settings over to Claude Opus 5.6 without changes, and the default effort is `medium` on both models. Claude Opus 5.6 charges more for input and for output. Two tasks remain for Messages API code making this move: check the data retention requirement of Claude Opus 5.6, and replace every Sonnet model that the code names as an advisor or as a fallback.